The archive operation on Workload Identity Federation (WIF) resources in the Claude Admin API performs a soft delete and is idempotent: calling it on a service account, issuer or rule that is already archived succeeds. Order matters, however. While a live federation rule references an issuer (`fdis_...`) or a service account (`svac_...`), archiving that issuer or account returns `400`. The rule has to be archived before the resources it points to.